Mei is a solutions architect at an asset manager. She has a list of headaches from connecting research tools over the Model Context Protocol (MCP), and she cannot tell which ones are her own mistakes, which ones peers have already solved, and which ones somebody in the community is working on.

Meetings of the MCP Financial Services Interest Group (FSIG) suit that uncertainty. They serve as an open industry forum with three purposes: sharing common problems, exchanging experience with existing MCP capabilities, and helping participants find relevant Working Groups and opportunities to contribute. A Working Group (WG) is a group that carries technical decision-making and delivery for its scope. Mei can bring an item from her list, hear how others handle it with what MCP offers today, and get pointed to the WG that covers whatever remains unresolved.